One assistant turn in the Claude API can be an entire tool-use loop containing several thinking blocks. When Claude thinks between tool calls, the manual thinking budget covers all of those blocks together, which is why it may be set higher than `max_tokens`. A Claude Haiku 4.5 request with `max_tokens` of 16000 and `budget_tokens` of 20000 is allowed when it sends the `interleaved-thinking-2025-05-14` beta header. Without interleaving, `budget_tokens` has to stay below `max_tokens`. The feature behind the exception is interleaved thinking.